The `transformations` field on a Claude API image block lets a developer have an oversized image rejected with an error, where it would normally be downscaled to the model's resolution limits. One category needs no such setting: screenshots and zoom images returned in a `tool_result` to the computer use and browser use toolsets. The API never downscales those and answers an oversized one with a validation error, so the application has to resize them first.